`daily-brief/` is a Claude Managed Agents quickstart that posts one short brief to Slack every weekday morning, drawn from your Slack channels and GitHub pull requests. It has no host process. Its six resources are an agent, an environment, two memory stores, a vault and a cron deployment, and all of them are files applied with this command:

```
ant apply
```

Setup therefore amounts to one script plus two vault credentials.